**Decision Guide: Which DrugBank Analysis Fits the Question?**

The DrugBank plugin for Claude brings DrugBank's Biopharma OS into Claude, and its marketplace listing describes several kinds of analysis. The starting point of a question usually indicates which one to ask for.

**If the question starts from a specific target,** ask for target diligence. The plugin returns every drug that hits the target, each drug's action type and phase, and safety liabilities such as adverse effects and interactions.

**If the question is about trials,** ask Claude to track the clinical pipeline. Trials can be queried by phase, by sponsor, by recruitment status and by intervention, and this works across any therapeutic area.

**If the question is how members of a drug class compare on safety,** ask for a safety benchmark. Five things can be set side by side:

- mechanisms
- approval status
- safety profiles
- drug-drug interactions
- categorized trial stop reasons

**If the question starts from the user's own modality** and no target has been chosen yet, ask for modality-fit targets. DrugBank uses this term for validated targets where the incumbent drugs carry liabilities that the user's modality could address.

**Telling close cases apart.** Target diligence and modality-fit discovery both deal with targets and liabilities, but diligence examines a target already in hand, whereas discovery searches for candidates. Pipeline tracking and safety benchmarking both draw on trials, but tracking filters them by attributes such as recruitment status, whereas benchmarking compares the categorized reasons that trials stopped.